**Q: I set my own `defaultMode` in `~/.claude/settings.json` ages ago. Now that auto is Claude Code's built-in default, will my choice get overwritten?**

No. If `~/.claude/settings.json` sets a `defaultMode` other than `auto`, and no other settings file sets one, your sessions continue to start in the mode you picked.

You may get a one-time question about it. On Pro, Max, Ultra, and Team plans, and in sessions that don't fetch feature flags, Claude Code asks once whether you want to change the setting to auto mode, in which a classifier model reviews actions in your place. The question shows up in the terminal or in the VS Code extension. Decline it and your `defaultMode` value remains exactly as it was.